**Q: We run our conferences out of Salesforce using Blackthorn Events. Is there a way for Claude to work with that data without me exporting spreadsheets every time?**

Yes. Blackthorn Forge MCP for Native Salesforce Event Management, listed in the Claude marketplace, is built for that. It is Blackthorn's MCP server, meaning a server that gives Claude a set of tools to call. Blackthorn Events turns Salesforce into an event platform, and the server lets Claude operate that platform directly, with no exports and no copy-paste. Through it, Claude can create, query and report on events, attendees, tickets, sessions, forms and email campaigns. The work happens live against your Salesforce org, which is your organization's own Salesforce environment.